The OAuth authorization server that accepts Claude Managed Agents workload authorization grants (beta, by request) must meet two conditions. First, it must accept JWT bearer token requests, as defined in RFC 7523, without client authentication. Second, it must let you inspect the JWT's header and claims. The grant is the short-lived JWT, identifying an agent and its organization, that Anthropic sends to the token endpoint.